**Version retention: one rule, one exception, one workaround**

Retention for memory versions in Claude Managed Agents memory stores (beta) is counted from the moment each version is written. A memory version is the immutable `memver_...` snapshot produced by a change to a memory.

- Rule: a version is kept for 30 days and might be deleted after that.
- Exception: the recent versions of a live memory, one that hasn't been deleted, are always kept regardless of age.
- Workaround: history that has to last longer must be exported through the API.